Rosa maintains an MCP server for a travel agency's assistant. It already borrows the client's language model instead of holding its own API key, but the model guesses at weather conditions when it could be looking them up.

Model Context Protocol sampling, where a server asks the client for an LLM generation, supports tool use. Rosa adds a `tools` array, and optionally `toolChoice`, to the params of her `sampling/createMessage` request. She first checks that the client declared this capability:

```json
{"_meta": {"io.modelcontextprotocol/clientCapabilities": {"sampling": {"tools": {}}}}}
```

Servers MUST NOT send tool-enabled requests to clients that have not declared `sampling.tools`.

Sampling is deprecated as of protocol version `2026-07-28`. A new implementation SHOULD NOT adopt it, and an existing one like Rosa's SHOULD migrate to integrating directly with LLM provider APIs.